**Retrospective: a Claude Fable 5.2 upgrade that changed too much at once**

*What happened.* A team moved its data-pipeline agent to Claude Fable 5.2 and, in the same commit, pasted six new paragraphs into the system prompt. Token use changed, and nobody could say which paragraph was responsible or whether any of them addressed a real problem.

*What went wrong.* The paragraphs were written before anyone had watched the model work, and they all shipped together. For Claude Fable 5.2, a prompt addition should answer a behavior that the team has observed. Additions go in one at a time, and each is measured for its effect and its token cost on the team's own tasks.

*The second attempt.* The team reverted the commit and followed the recommended four-step order.

1. It set `effort`, the setting that governs how much the model thinks and how many tokens it uses, to `high` explicitly. It then ran the same evals at `medium` and at `xhigh`.
2. It reviewed the prompts and harness text inherited from the earlier model.
3. It ran its longest agentic tasks and looked for five behaviors: stopping early, asking for approvals the model doesn't need, going quiet, delegating more than the task needs, and adding to existing code where a restructure was wanted.
4. It applied a fix only for each behavior it saw, singly, with measurements after each.

*Outcome.* Step 3 turned up two of the five behaviors, so four of the original paragraphs were never restored. The team tried each new prompt in new conversations only, because resuming a stored Claude Fable 5.2 conversation after changing `system` can fail the prefix check and return a 400 error.